**Client and proxy timeouts on Claude API streams with thinking**

The timeout on a client or proxy ends a connection once its timer runs out, and on a streamed Claude API request that can happen while Claude is still thinking. There are two ways to fix it. One is to reset the timer whenever any stream event arrives. The other is to raise the timeout value. Apply the change to whichever component holds the timer, the client or the proxy that the stream passes through.